To report on what an Anthropic organization has used and what it has cost, turn to the Usage and Cost Analytics API (beta), which serves both Console and Claude Enterprise organizations. Usage comes from `list` on `client.beta.organization.analytics.usage` in Python, `ant beta:organization:analytics:usage list` in the CLI, or `/v1/organizations/analytics/usage` over HTTP. Cost follows the same pattern: `client.beta.organization.analytics.cost`, `ant beta:organization:analytics:cost list` and `/v1/organizations/analytics/cost`.